Replace or merge: a field in a Claude Platform user profile update follows one of these two rules. Replacement of the stored value applies to `name`, to `access_type` and to every field sent within `external_user_details`. Under merging, keys left out of the request stay as they are, keys sent with a value overwrite the old one, and keys sent as an empty string get deleted. In `POST /v1/user_profiles/{id}`, that key-by-key treatment belongs to `metadata`.